Priya runs a small translation agency and spends her afternoons copying text out of browser tabs into a chat window so that Claude can work with it. She wants Claude to act in the browser itself and wonders whether her subscription covers that.

The product she needs is Claude in Chrome, which lets Claude access websites and take actions on them under permissions she controls. It is available on paid plans: Pro, Max, Ultra, Team, and Enterprise. Priya's Pro subscription qualifies. She can use it in three places: the Chrome side panel, Claude Cowork, and Claude Code. Her freelance developer, who is on Max, could therefore use it from Claude Code. Before starting, both should read Anthropic's article "Use Claude in Chrome Safely" to understand the risks of browser-based AI.